**Q: This has always confused me: when is a trial actually "over"? How does Anthropic's clinical-trial-protocol skill want that written?**

The skill, in the anthropics/healthcare repository, separates three questions in subsection 4.4, End of Study Definition.

An individual participant completes the study at the last visit or procedure in the SoA (the protocol's schedule of visits and procedures), including final follow-up. The study as a whole ends globally when the last participant completes the last visit, at database lock, or on a specific date. The subsection also states the circumstances for stopping early, which include safety concerns, futility, external data, a regulatory decision or a sponsor decision. Claude is given a target of about 20 lines for all three.